To check which `traceparent` header went out with a Claude Messages API request, you need access to the outgoing HTTP request. That header is how the Claude API finds the OpenTelemetry span created by the `anthropic` Python SDK (tracing is in beta). Tracing itself works identically with an ordinary `client.messages.create()` call, which yields the same span. For reading the header, go through `with_raw_response`, and recover the message with `parse()`.

```python
import anthropic

client = anthropic.Anthropic()
raw = client.messages.with_raw_response.create(
    model="claude-sonnet-5-5",
    max_tokens=100,
    messages=[{"role": "user", "content": "Name one primary color."}],
)
traceparent = raw.http_response.request.headers["traceparent"]
message = raw.parse()
```